Split-endpoint discovery metadata, used when OAuth is routed through a Claude Platform MCP tunnel (research preview), is the response your authorization server returns at `/.well-known/oauth-authorization-server`. It points `authorization_endpoint` at your existing allowlisted hostname and points `issuer`, `token_endpoint` and `registration_endpoint` at the tunnel:

```json
{
  "issuer": "https://auth.<tunnel-domain>",
  "authorization_endpoint": "https://<your-allowlisted-host>/authorize",
  "token_endpoint": "https://auth.<tunnel-domain>/token",
  "registration_endpoint": "https://auth.<tunnel-domain>/register",
  "code_challenge_methods_supported": ["S256"]
}
```